**Q: If `claude-security --tui` turns up vulnerabilities, it exits non-zero, right?**

No. Findings, the flaws confirmed by the scan's verifier agents, do not change the exit code. The codes from a Claude Security full-screen scan describe whether the scan ran:

- **0:** the scan is complete, or it had nothing to scan.
- **1:** the scan is not complete.
- **2:** no scan started.

A completed scan with findings therefore exits with 0. To learn what was found, look at what the command prints when you quit the view: a summary and the paths of the report files.